**Q: What machining information does Claude for Manufacturing need before it can estimate hours on a quote?**

The plugin's `quote-build` skill derives hours from machining data that the `onboarding` skill captures in Step 7. That data has four parts:

- Machine classes, each with its work centers, cell, setup hours and tool-change time.
- Cutting data per material and tool class (SFM and chip load), or the name of the plant's Fusion tool library.
- The variance-flag threshold.
- The stale interval for cost history.

A routing or asset export handed over in Step 2 (the bulk document drop) or Step 3 (the export folder and dropped files) answers most of this, so those questions become "confirm or correct."